**Our plugin repo for Claude Desktop on 3P pulls one plugin in as a submodule and keeps some big files in LFS. Will that work in the marketplace?**

No. Claude Desktop doesn't fetch git submodules, and it doesn't fetch files stored in Git Large File Storage (LFS), so that content wouldn't arrive on devices. In a git-hosted plugin marketplace, which is a repository holding your plugins and the catalog that lists them, commit each plugin's files as regular files.

For layout, give every plugin its own folder in the repository, for example `plugins/expense-policy`. Copy the submodule's files into such a folder and commit them directly, and move the LFS-tracked files back to ordinary commits.